Checking the output of a long Claude Fable 5 run can be done in two ways: the agent can critique what it wrote, or a different agent with a clean context can examine it. The second approach tends to work better, and the agents that do it are called fresh-context verifier subagents. Write the verification requirement directly into the long-run prompt, so that checking is a stated part of the job.